**Work items polled but not acknowledged**

Once a work item has been polled and has not yet been acknowledged, the Claude API's work queue statistics treat it as being processed. To see how many items in an environment are in that state, call the beta Get Queue Statistics endpoint, `GET /v1/environments/{environment_id}/work/stats`, and read the returned `BetaSelfHostedWorkQueueStats` object. The number sits in `pending`, which defaults to 0. Items still waiting to be picked up are counted in `depth` instead.